**Tool results go in user turns. Does each one count as new user content that resets the cache?**

*I'm new to agents on the Claude API. Mine uses thinking plus prompt caching and makes eight or nine tool calls in a row with no human input.*

No. With thinking and prompt caching together, the cache remains valid as long as the user messages contain only tool results. Your run of back-to-back tool calls fits that description.

Behavior varies by model only once a user turn holds something other than a tool result. Claude Opus 4.5 and later Opus models, Claude Sonnet 4.6 and later Sonnet models, Claude Haiku 5.5, and every Claude Fable and Claude Mythos model keep the cache valid then too. Other models invalidate the cache and strip previous thinking blocks.